Every night, a property-management tool sorts maintenance requests using Claude Haiku 4.5 on Claude Managed Agents. Too many jobs fail their checks, and the developer has wrapped them in a retry loop while pricing out a much larger model.

The newer model in the same family is worth testing first. Claude Haiku 5.5 suits high-volume work with checkable outputs. On Anthropic's Claude Managed Agents task set, Claude Haiku 4.5 as served passed 62% of attempts, while Claude Haiku 5.5 at `medium` effort passed 93%. Token cost per attempt fell from $0.041 USD to about $0.010 USD, which came to about 84% less per passed attempt.

Those figures come from one run per model. Before switching, the developer should work through the migration guide, since changing only the model ID can cause errors, and compare cost per completed task on real maintenance requests.